**Three similar program IDs are confusing me: `anthropic-efs`, `anthropic-edc`, `anthropic-efs-platform`. Which does an approved platform on Amazon Bedrock turn on for its account?**

Only `anthropic-efs-platform`. That identifier is the program for companies offering Enterprise Frontier Safeguards (EFS) to their own customers, and once Anthropic has approved your application you enroll the AWS account like this:

```bash
aws bedrock put-trusted-access-program-account-enrollment \
  --program-identifier anthropic-efs-platform \
  --opt-in enabled \
  --region us-east-1
```

The other two remain disabled for the account. `anthropic-efs` is EFS itself, which should be on only for eligible end customers' projects, and `anthropic-edc` is Enterprise Data Controls.